**I'm new to this. My team's AWS environment is GovCloud, and Claude's long answers sometimes hit the length limit partway through. Can I use the pause-and-continue feature through Bedrock?**

Not in AWS GovCloud. The feature you mean is Resumable Messages, a beta that lets Claude finish one assistant turn over several requests: the API pauses the response and hands back a resumption token for the next request. It is not available in AWS GovCloud on Amazon Bedrock.

Switching to the other Bedrock offering doesn't help, because Amazon Bedrock (bedrock-runtime) carries the same GovCloud exclusion. Both offerings do have Resumable Messages in beta outside AWS GovCloud, each for its own list of Claude models.